Workspace limits on the Claude API are spend limits and rate limits that an organization sets for each of its workspaces. Their purpose is to protect the organization's workspaces from overuse. They work only as lower limits: a workspace limit can't raise the organization's own limits. Availability is narrower on two platforms. Claude Platform on AWS has no per-workspace rate limit configuration, and neither it nor Claude Models on Google Cloud (Anthropic managed) offers spend limits for the default workspace.